Priya runs operations for a small online shop and has a slow product page and a pile of logs. Her question is what to search for to tell whether the cache has gone cold, meaning it is empty and every request is reaching the database behind it.

The made-up incident INC-2190, one of the sample write-ups in the seed memory of Anthropic's "Ship Your First Managed Agent" workshop (cwc-workshops repository on GitHub), shows two signals that move together. Its `cache_hit` log lines dropped to zero. At the same time, `sku_stock` queries went from almost none to about 1/s, appearing on every request. A working cache answers lookups before they reach the database, so those queries are normally almost absent; once a Redis restart emptied it, lookups fell through to db-inventory.

Priya can count her own cache-hit lines and backing-database queries before and after the slowdown and look for that swap.